Lars teaches a valuation course and wants a worked layout that shows students how a company's sales turn, line by line, into profit per share.

The income statement template in the Task 2 workflow of the initiating-coverage skill provides such a sequence. The skill is part of the equity-research plugin in Anthropic's financial-services repository. From top to bottom, the template runs:

1. Total revenue
2. Total COGS (cost of goods sold)
3. Gross profit
4. Operating expenses
5. EBITDA (earnings before interest, taxes, depreciation and amortization)
6. EBIT (earnings before interest and taxes)
7. Interest expense
8. Interest income
9. Other income/(expense)
10. Pre-tax income
11. Income tax
12. Net income
13. Shares outstanding
14. Earnings per share

Lars can point out that EBITDA and EBIT appear after operating expenses, and that share counts come just before earnings per share.